# Pre-send checklist for a message that carries late tool results

Run through these checks before posting a Claude Messages API request that uses async tools. An async call is a custom tool call whose first `tool_result` had `status: "running"`, and a late result is any later `tool_result` for that call.

1. **Does each block point to the original call?** Its `tool_use_id` must be the ID of the earlier call, and it travels in the next `user` message, which may also answer a `wait` call. A final result can omit `status`.
2. **Does each call appear once?** One message holds one result per call. Merge several late outputs into a single block, separate text with line breaks, and use the newest output's `status`. A call's first running result is never merged with a late output.
3. **Are results ahead of text?** All `tool_result` blocks precede any text. Their order among themselves doesn't matter.
4. **Does the message fit Claude's last response?** If that response made tool calls, the late result rides in the message that answers them. If it ended the turn, the late result may be the entire message, unless the response was empty. An empty response needs separate handling, and so does a response with a server tool call or an MCP connector call that still lacks a result.
5. **Is the tool still in `tools`?** Its definition belongs in every later request of the conversation, including after the call ends. Leaving it out returns a 400 error.

This message passes checks 1 to 4 after a non-empty response that ended the turn:

```json
{
  "role": "user",
  "content": [
    {
      "type": "tool_result",
      "tool_use_id": "toolu_07",
      "content": "Job 31: compile step done.\nJob 31: packaging started, still running.",
      "status": "running"
    }
  ]
}
```